Reporting on how much several Claude for Government organizations used Claude, and what that usage is estimated to cost, calls for a key that reaches across the tenant. Such a key gives a script figures from the Analytics API as a single tenant-wide total or broken out per organization. Its responses never contain who the members are (names, email addresses, IDs), nor their conversations, their files, or any text they entered into Claude. This key is called a tenant usage key, and it is in beta.